Is a request free when Claude Fable 5.2 declines it before generating anything? The answer isn't the same for every refusal. The request always uses up part of your rate limits, charged or not. For this kind of response, marked `stop_reason: "refusal"` and arriving ahead of any output, the thing that decides billing is the refusal category.